**Q: Getting "permission denied" while installing Claude Code. Which permission is it complaining about?**

Read the rest of the message, because two different locations can be at fault.

If the error names your shell config file, that file isn't writable. You would see `zsh: permission denied: /Users/you/.zshrc` for zsh or `bash: /home/you/.bashrc: Permission denied` for bash, with your own username in the path. The fix is to make that shell config file writable.

If the error during install is `EACCES: permission denied`, the target is different: fix the permissions of the directory that Claude Code installs into.